**Installing an MCP Bundle in Claude Desktop**

An MCP Bundle (`.mcpb`) is a zip archive holding a local MCP server and its manifest. Users can install one in Claude Desktop in any of three ways:

- Double-click the `.mcpb` file.
- Drag and drop the `.mcpb` file into the Claude Desktop window.
- Go to **Settings > Extensions > Advanced settings > Install Extension…** and select the `.mcpb` file.